CoCounsel Legal is a plugin listed in the Claude marketplace on claude.com, where it can be added to Claude. Its subject is legal research. According to its marketplace listing, the plugin "delivers comprehensive Westlaw Deep Research reports with inline, linked citations to Westlaw and Practical Law sources." The citations therefore appear within the text of a report, and each one links to material from Westlaw or Practical Law.